To have both zero data retention (ZDR) and your own encryption key in one Claude Platform workspace, you can't use legacy zero data retention (Legacy ZDR), which doesn't share a workspace with a key. The route that works is attaching a customer-managed encryption key (CMEK) to a workspace on Enterprise Frontier Safeguards (EFS), currently in beta. There, the workspace's Sealed Safety Data reaches your bucket already encrypted by Anthropic under that key.